Which block type references a Files API upload in the Anthropic Rust SDK depends on what was uploaded. A document such as a PDF goes through `DocumentBlockParam::from_file_id`. If the uploaded file is an image, the message needs the image block type instead, so the file's ID is passed to `ImageBlockParam::from_file_id`.

```rust
let file = client.files().upload(upload).await?;
let image = ImageBlockParam::from_file_id(&file.id);
```